**`client.messages.create` with an image and a question**

`client.messages.create` in the Anthropic Python SDK accepts a user message whose `content` list mixes block types. The Claude Cookbook's vision best-practices notebook (May 8, 2024) places the image block first and a text block with the question after it, then sends the list to `claude-opus-5-5` with `max_tokens=2048`.

```python
import base64
from anthropic import Anthropic

client = Anthropic()
MODEL_NAME = "claude-opus-5-5"

with open("../images/best_practices/nine_dogs.jpg", "rb") as f:
    data = base64.b64encode(f.read()).decode("utf-8")

message_list = [
    {
        "role": "user",
        "content": [
            {
                "type": "image",
                "source": {"type": "base64", "media_type": "image/jpeg", "data": data},
            },
            {"type": "text", "text": "How many dogs are in this picture?"},
        ],
    }
]
response = client.messages.create(model=MODEL_NAME, max_tokens=2048, messages=message_list)
```